# Pairing session: adding Bedrock support to Go, Java, Ruby, PHP and Rust services

Noor and Dan are connecting five services to Claude in Amazon Bedrock on the `bedrock-mantle` endpoint.

**Dan:** The Go service is done. I ran `go get github.com/anthropics/anthropic-sdk-go/v2/bedrock` and built the client with `bedrock.NewMantleClient(context.Background(), bedrock.MantleClientConfig{AWSRegion: "us-east-1"})`.

**Noor:** That returns an error along with the client, so check it. You send with `client.Messages.New` and an `anthropic.MessageNewParams` holding `Model: "anthropic.claude-opus-5-5"`, `MaxTokens: 1024` and `Messages`. Text comes out through `block.AsAny().(anthropic.TextBlock)`.

**Dan:** For Java, is `anthropic-java` enough?

**Noor:** No, add `anthropic-java-bedrock` too. Both are in group `com.anthropic` at version 3.27.0. The Gradle lines are `implementation("com.anthropic:anthropic-java:3.27.0")` and `implementation("com.anthropic:anthropic-java-bedrock:3.27.0")`.

**Dan:** And the other three?

**Noor:** Ruby takes `bundle add anthropic` and `bundle add aws-sdk-core`. PHP does it in one command, `composer require anthropic-ai/sdk aws/aws-sdk-php`. Each brings an AWS library beside the Anthropic SDK. Rust uses a feature, `cargo add anthropic --features bedrock`, along with `cargo add tokio --features macros,rt-multi-thread`.

**Dan:** I'd like the region out of the code. Our hosts set `AWS_DEFAULT_REGION`.

**Noor:** When no region is passed and `AWS_REGION` is unset, every SDK except Java tries that variable. Java reads the environment only when you call `BedrockMantleBackend.fromEnv()`, and that uses the default AWS Region provider chain.

**Dan:** What else does that chain check?

**Noor:** The AWS config file and EC2 instance metadata. For these five services, set `AWS_REGION` on the hosts and have the Java service call `fromEnv()`.